**Comparison: Configuration, Code and Optional Features in the mcp-builder Checklist**

Anthropic's anthropics/skills repository contains the mcp-builder skill, whose Node/TypeScript MCP server guide closes with a quality checklist. The guide is written for v1 of the TypeScript SDK (`@modelcontextprotocol/sdk`) and should be used only by projects that already depend on v1, since new servers are directed to the v2 guide. Three of the checklist's groups differ in what they examine and in whether they carry a condition.

| Group | What it examines | Stated condition |
|---|---|---|
| Project Configuration | Dependencies, build output, entry point | None |
| TypeScript Quality | How types are declared | None |
| Advanced Features | Resources, transport, notifications, SDK typing | "where applicable" |

Project Configuration concerns setup and output. All necessary dependencies belong in package.json, the build script has to leave working JavaScript in dist/, and dist/index.js has to be configured as the main entry point.

TypeScript Quality concerns the code itself. Among its items is a ban on the `any` type, with `unknown` or proper types as the replacement. Each async function also needs its `Promise<T>` return type written out explicitly.

Advanced Features is the group whose heading limits its reach. Where applicable, a server registers resources (data exposed for URI-based access) for appropriate data endpoints and configures a suitable transport, either stdio or streamable HTTP. It also implements notifications for dynamic server capabilities and stays type-safe with the SDK interfaces.